For her company-wide report, a learning and development manager wants to score employees by reading their AI chats and checking boxes: did they state the goal clearly, did they say who the audience was?

That checklist comes from early work on AI fluency, which catalogued behaviors observable in an AI conversation, such as clarifying the goal or identifying the audience. Claude Academy's tutorial "Building AI-fluent organizations" says these behaviors are still decent coaching pointers for someone getting started. They are no longer an effective way to measure AI fluency at scale, because model intelligence has improved enough that AI can handle some of them without the user.

The manager can keep her checklist for coaching beginners. For the organization as a whole, the tutorial points her to three levers: mindsets, skills and access.